The keyless direct Foundry path of the Claude Office add-in has no customer backend; Azure validates the token itself. The token's `aud` is `https://cognitiveservices.azure.com` and its `scp` is `user_impersonation`. Azure checks the signature and audience, then authorizes the call according to the user's Cognitive Services User role on the resource. As the claude-for-msft-365-install plugin explains, `user_impersonation` is a delegated permission for the add-in's per-user interactive sign-in, not a server-side on-behalf-of exchange, which Azure AI resources do not support.